**Managing Claude Desktop and the Claude Office add-in in one place**

An organization that wants a single place to administer both Claude Desktop and the Claude add-ins for Excel, PowerPoint, Word, and Outlook may already have one. The condition is where it manages Claude Desktop today. If that happens in the Enterprise Admin Console, then Claude for Microsoft 365 can be managed from the same Enterprise Admin Console as well.